**How do I match an Inference hooks denial in Anthropic's feed to the record in our inspection provider's console?**

Use the two identifiers on the `inference_hooks_request_denied` activity from the Compliance API's `GET /v1/compliance/activities`. `reference_id` is the one meant for the provider's console: it is the Inference hooks endpoint's own identifier for the scan, and it appears only when the endpoint returned one. `request_id` comes from the other side. It is Anthropic's identifier for the denied request, and the same value was sent to your endpoint as `request_id`, so it lines up with what the endpoint received. Both fields are optional and may be null, so handle denials where one of them is missing.